While debugging a Claude Messages API call that didn't run on Priority Tier (legacy, for existing commitment holders), an engineer needs to separate two cases: the request qualified but was over the limit, or it never qualified. The assigned tier in `usage.service_tier` answers only what happened. Eligibility shows up elsewhere, in whether the response carries headers such as `anthropic-priority-output-tokens-remaining`. If the `anthropic-priority-*` headers are there, the request was eligible, including when it was over the limit. They accompany `service_tier="auto"` requests to a model that has a commitment.